**Q: I need Claude Code to dig through a pile of big files for some background research, but I don't want that to swamp the conversation I'm in the middle of. Any way around it?**

Send the research to a subagent. A Claude Code subagent works in its own separate context window, so the large file reads happen there and stay out of your main conversation. What returns to you is only the subagent's summary plus a small metadata trailer.

Anthropic's illustrative example session shows the size of the saving: the subagent used 9,890 tokens in its own window, while its summary added 420 tokens to the main context. Those figures are examples, and real numbers depend on the files involved.